A robotics company's review tool shows the latest messages of each desktop session first. On one very long session, the third page fails again and again, and the tool's retry loop makes no progress.

The tool reads `GET /v1/compliance/apps/sessions/local/{session_id}/messages` in the Claude Compliance API with `order=desc`. A 400 whose `error.details.error_code` is `transcript_page_read_limit_exceeded` should never be retried. The session should be read oldest first instead, in a new walk (one pass through its pages):

1. Send the request without `page`, and either without `order` or with `order=asc`.
2. Pass each response's `next_page` value as `page` until `next_page` is `null`.
3. Deduplicate on `id`, because messages stored from the newest-first read keep the same `id`.

Give this walk a client request timeout of at least 5 minutes. The two pages already saved can stay, as matching on `id` prevents double entries.